**The Government of Alberta and Claude Code**

The Government of Alberta had been using Claude Code for cybersecurity work on its government systems, according to an Anthropic article dated July 6, 2026. Anthropic said the government ran Claude Code with both Opus and Sonnet models to review its systems, find vulnerabilities, and fix them. The article is titled "Government of Alberta uses Claude to find and fix cybersecurity vulnerabilities across government systems."